**Q: I'm sketching a data model for chat file metadata from the Claude Compliance API. Which fields come back when I look up a file?**

A request to `GET /v1/compliance/apps/chats/files/{claude_file_id}` returns a `FileRetrieveResponse` object with nine fields:

- `id`: the file ID
- `claude_chat_ids`: chats the file is attached to
- `created_at`: the creation timestamp, in date-time format
- `filename`: the display name, or null if not set
- `md5`: a hash recorded at upload time, or null
- `message_ids`: chat messages the file is attached to
- `mime_type`: the MIME type, or null
- `purview_sensitivity_labels`: Microsoft Purview sensitivity labels at upload, or null
- `size_bytes`: the size in bytes, or null

The object holds metadata only, and the file's bytes come from the sibling `/content` endpoint.